**Usage limits for code execution and file creation in Claude**

Code execution and file creation is the Claude app capability that runs code to build Excel, PowerPoint, Word and PDF files inside a conversation. It draws from the usage limits that come with your plan, whether that plan is Free, Pro, Max, Ultra, Team or Enterprise. Creating files uses more of that limit than a normal chat with Claude does, so a request to build a spreadsheet or slide deck counts more heavily against your allowance than an ordinary question and answer.